**GitHub proxy: credential substitution for git and API requests**

The GitHub proxy, which handles GitHub operations for Claude Code cloud sessions in Anthropic-hosted environments, substitutes credentials in two ways. For git, the client inside the session's virtual machine (VM) uses a scoped credential, and the proxy verifies it and swaps it for your actual GitHub token. For API requests, calls from the built-in GitHub tools, and from the `gh` command under the `proxy-injected` placeholder, go out with your real credentials substituted.